An organization that stops answering, in the Compliance API's daily Security posture check, is one that got a 200 from the endpoint earlier and now gets a 404 on several runs in a row. The cause does not change how you handle its records. Resolve its placeholders (the stand-ins for what the Activity Feed store or the endpoint lacks) and its unresolved mismatches with no review. Keep calling the endpoint for the organization, and reopen those records if a 200 comes back.